**Q: I've done plenty of OAuth. Once the callback arrives with the code, my MCP client can exchange it straight away, correct?**

A check comes first. In the Model Context Protocol (MCP) authorization flow for HTTP-based transports (specification version 2026-07-28), once the user authorizes, the authorization server redirects the browser to your callback with the authorization code and `iss`, the issuer identifier. The client validates `iss` against the issuer it recorded before opening the browser, following RFC 9207, and only then sends the token request. The comparison is a simple string comparison. If `iss` is absent, reject the response when the server's metadata sets `authorization_response_iss_parameter_supported` to `true`, and proceed when that field is `false` or absent.